A hand-tool company is accused of copying a competitor's patented screwdriver design. Its product manager says the shared tip shape exists only because it has to fit the screw, and he asks whether that helps. The infringement-triage skill in the ip-legal plugin of anthropics/claude-for-legal includes a functional-vs-ornamental filter for this kind of dispute. Design patents protect ornamental features only, and functional features are not protected. If the accused similarity is in features dictated by function, the skill tells Claude to flag that the overlap may fall outside the patented scope. In the design patent triage, Claude walks the features and flags which look functional and which look ornamental. This is a flag for attorney review, and the skill routes anything beyond first-pass triage to a design patent specialist.